**Group configurations don't merge**

A group configuration in Claude Code server-managed settings (Enterprise plans, not yet with HIPAA enabled) stands alone. It isn't combined with other groups' configurations, and it doesn't inherit from the organization-wide configuration. Each one therefore has to contain the full set of settings intended for its group. A restriction meant for all members must be written into every group configuration and also into the catch-all, the configuration for members who match no group configuration.